**Q: Does fast mode always need a beta header? And what else should I check before adopting it?**

Whether fast mode in the Claude API needs a beta header depends on the model. Before adopting it, confirm that your model is on fast mode's supported list, that it's available on your platform and that you have access. Fast mode has its own pricing and its own rate limits. It can't be combined with certain things, and it interacts with prompt caching. Anthropic also documents a fallback pattern for it. All of this is at `https://platform.claude.com/docs/en/build-with-claude/fast-mode.md`, which also says which tokens the pricing applies to and explains what fast mode speeds up in terms of output tokens per second versus time to first token.